Reading a page's heading or moving from one site to another is webpage work: navigating, reading and interacting. Claude does that kind of work through the browser use tool. Clicking and typing in a program shown on a desktop is a different kind of work, where Claude looks at screenshots and responds with mouse and keyboard input, and that is the computer use tool. Anthropic's Python and TypeScript SDKs offer a beta toolset for each.